**Claude Code 2.1.144: fewer spurious tool errors during search**

Claude Code 2.1.144 cut down false tool errors during search in two ways. First, viewing a file with `head` or `tail` satisfies the read-before-edit check, the check that a file was read before it is edited. Second, a "no matches" result, which is exit code 1, is no longer reported as a command failure when it comes from `egrep`, `fgrep`, `git grep` or `git diff`.